Cost of equity in Task 3 (Valuation Analysis) of the initiating-coverage skill, from Anthropic's anthropics/financial-services repository, is computed with CAPM, the capital asset pricing model:

```
Cost of Equity = Risk-Free Rate + Beta × Equity Risk Premium
```

The risk-free rate is the 10-year Treasury yield, whose current level is to be checked; 4.0-4.5% as of late 2024 is offered only as an example. Beta is the company's beta from Bloomberg/FactSet or a peer average, and the equity risk premium is 5-6%, the historical average.